**Q: Where's the button? I'm an Owner and I can't find where to add our GitHub Enterprise Server for Claude Code.**

It is under **Organization settings > Git providers** on claude.ai. On that page, find the GitHub Enterprise section. The button's label depends on what is already set up: it reads **Connect** for your first GitHub Enterprise Server (GHES) instance, and **Add instance** if one is already connected. Click it, then select **Set up automatically** to begin the guided setup, which creates the GitHub App on your instance from a generated manifest. The direct address is `https://claude.ai/admin-settings/source-control#github-enterprise`. GHES support is available on Team and Enterprise plans.